**`cp compose.config.yaml "<new-directory>/"`**

This command copies your settings file into the new Compose directory during a Docker Compose upgrade of self-hosted Claude Managed Agents:

```bash
cp compose.config.yaml "<new-directory>/"
```

Run it from the old Compose directory, with the new directory's full path in place of `<new-directory>`. It's needed when you rerun `keep-names.sh`, the script that records database and volume names, after the script failed or didn't run the first time. Without the file, the server starts with default settings and gives no warning.